Six weeks into a bathroom remodel, Wei keeps a block of text on his desktop describing the style, the chosen tile, and the budget. He pastes it into Claude whenever a new question comes up, and it is usually out of date.

A Project in Claude suits long-running work like this, because it keeps decisions, quotes, and progress organized as the renovation unfolds. Wei adds the style guide, his material choices, and his budget decisions to the project's files. With that material in the Project, he can ask Claude a question weeks later, such as how a new quote compares with his budget, without re-explaining everything.